**The Claude API monitoring partners all look interchangeable to me. Do Datadog, Grafana Cloud, Honeycomb and Tempo actually differ?**

They do, and each integration for Claude API usage and cost has its own focus:

- **Datadog** provides LLM Observability with automatic tracing and monitoring.
- **Grafana Cloud** is an agentless integration that comes with out-of-the-box dashboards and alerts.
- **Honeycomb** offers advanced querying and visualization through OpenTelemetry.
- **Tempo** attributes usage and cost to Jira work items.

Match the choice to your need. A team that wants to know which Jira work item the spend belongs to would look at Tempo, while one that doesn't want to run an agent would look at Grafana Cloud. All four are ready to use without custom code.